**How do I find out when Anthropic might retire a Claude model my app depends on?**

Check the "Model deprecations" page on Claude Platform: https://platform.claude.com/docs/en/about-claude/model-deprecations. It reports two things. One is a model's lifecycle status, meaning where the model currently stands. The other is its retirement commitment, meaning what Anthropic has committed to about when the model is retired.

Claude Fable 5.1 shows what those values look like. Its status is Active (legacy), it was released on September 1, 2026, and its retirement is set for not sooner than September 1, 2027. That wording gives an earliest possible date, so don't read it as a fixed shutdown day.